Kwame maintains CI for a sneaker shop and needs agent tests that run on every change without calling the model API. The runner from the commerce-builder plugin's `/author-commerce-evals` command has a replay mode that re-scores stored outcomes with no API access, and this is the mode CI runs. Known failures sit in a baseline keyed by case and scorer, with scorer keys such as `never_calls:checkout` or `rubric`. If a case is baselined for failing `rubric` and later starts failing `never_calls:checkout`, that counts as a new failure. Two guards cover missing data. A per-dataset pass floor catches a truncated recording. A dataset with no recordings yet is marked pending and skipped, and it is not counted as passed.